The tres-rollup-rules skill, from the TRES Finance plugin for Claude Code, treats existing rollup rules differently by status. A rollup rule consolidates repetitive sub-transactions into one entry per interval. When an Active or Pending rule already covers an (account, assetKey, direction) tuple, the skill tells Claude to skip that tuple so coverage is not duplicated. Disabled rules are to be ignored, since they are superseded versions and not live coverage. The skill also has Claude study the names of existing rules to learn the organization's naming convention.